**`withOptions()` in the Anthropic Java SDK**

`withOptions()` lets you temporarily use a modified client configuration while reusing the same connection and thread pools. You can call it on any client or service in the Anthropic Java SDK for the Claude API. It takes a lambda that changes settings on an options builder, and it does not affect the original client or service.

```java
import com.anthropic.client.AnthropicClient;
import com.anthropic.client.okhttp.AnthropicOkHttpClient;

AnthropicClient client = AnthropicOkHttpClient.fromEnv();

AnthropicClient clientWithOptions = client.withOptions(optionsBuilder -> {
    optionsBuilder.baseUrl("https://example.com");
    optionsBuilder.maxRetries(42);
});
```